"Cost tie with the right mechanism" and "cost win with the wrong mechanism" are two rejection cases in an eval-driven Claude cost-reduction search, where mechanism means the predicted reason a change should save money. The tie describes an edit that didn't bite: the expected effect appeared, but cost did not move. The win describes an unexplained confound: cost fell without the predicted cause, and the saving will not survive contact with production. Neither candidate is adopted.